**A resume request that lands in the wrong container**

One mistake undoes the progress of a paused Agent Skill operation: copying the first request's `container` value into the follow-up without adding anything. A `container` that lists only `skills` makes the Claude Messages API run the follow-up in a new container, so files created earlier in the turn are lost. The fix after a `pause_turn` stop reason is to take the container ID from the paused response, `response.container.id` in the Python SDK, and set it as `id` in the `container` object that also holds `skills`.